**FAQ: fast mode for developers who already use Claude**

*Do my prompts now go to a different model?*
No. Fast mode takes the Claude model you named and serves it with a faster inference configuration. Claude Mythos 5.2 in fast mode, for example, has the intelligence and capabilities of Claude Mythos 5.2 at standard speed.

*Is there a new endpoint?*
Messages API requests go to the same endpoint as before. You opt in by adding one parameter, shown here with the Python SDK on the Claude API:

```python
client = anthropic.Anthropic()

response = client.messages.create(
    model="claude-opus-5-5",
    max_tokens=4096,
    speed="fast",
    messages=[{"role": "user", "content": "Explain this stack trace"}],
)
```

*Will I need a beta header?*
That depends on the model. Some models need `fast-mode-2026-02-01` sent with Messages API requests in addition to the `speed` setting.

*My application is built on Managed Agents. Where does the setting go?*
Put `speed: "fast"` on the agent's model object. Setting it on the request is the Messages API pattern.

*Can I keep streaming?*
Yes, fast mode and streaming messages work together. The gain in output tokens per second is in fact most visible when the response is streamed.

*Does the speed setting affect zero data retention (ZDR)?*
It does not. Fast mode is ZDR eligible, and since it is the same Messages API endpoint with faster inference, ZDR applies whichever speed a request uses. Restrictions apply to Covered Models.